**How do I turn a paused agent back on with self-hosted Claude Managed Agents? I can't find an SDK method.**

Neither the SDK nor the `ant` CLI has a method for this, so you send a plain HTTP `POST` to the agent's `unpause` path on your own server. Put your agent's ID in the URL:

```bash
curl "$ANTHROPIC_BASE_URL/v1/agents/agent_local_011CYm1BLqPXpQRk5khsSXrs/unpause" \
  -sS \
  --fail-with-body \
  -X POST \
  -H "x-api-key: $ANTHROPIC_API_KEY" \
  -H "anthropic-version: 2026-10-21" \
  -H "anthropic-beta: managed-agents-2026-04-01"
```

Here `x-api-key` carries the server API key. If you authenticate with a single sign-on token, replace that header with `Authorization: Bearer $ANTHROPIC_AUTH_TOKEN`. A successful call returns the agent object, and its `status.type` reads `active`.